An engineering manager reads a transcript in which the assistant decided that a repair estimate looked suspicious for a minor collision and added fraud points for it. He asks whether that judgment is allowed in desk_agent, the eval in the anthropics/claude-cookbooks repository.

The fictional Acme Insurance manual forbids it. Step 9.9 lets the desk assistant score "Damage inconsistent with described facts" in only two cases. One is that the appraiser says so in the file notes. The other is that two or more estimate lines were removed under 9.4 item 1, the area check that drops a catalogue line whose area is not among those the appraiser confirmed. The step then tells the assistant: "Do not score it on your own view of the estimate." With no appraiser note and fewer than two such removals, the indicator stays unscored.